Six imports and one line of construction come before any call to the Claude Message Batches API in Anthropic's C# example. Three imports are `System`, `System.Linq` and `System.Threading.Tasks`; the other three belong to the Anthropic C# SDK. The construction line passes no arguments and produces the `client` on which `client.Messages.Batches` methods are later called, an `AnthropicClient`.

```csharp
using System;
using System.Linq;
using System.Threading.Tasks;
using Anthropic;
using Anthropic.Models.Messages;
using Anthropic.Models.Messages.Batches;

AnthropicClient client = new();
```